**I'm new to vaults in the Claude API and I just stored an OAuth credential for an MCP server. Is there some way to check it?**

There is a dedicated endpoint for that in the beta Claude API for vaults, called Validate an MCP OAuth Credential. You send a `POST` request to the credential's path with `/mcp_oauth_validate` on the end:

```
POST /v1/vaults/{vault_id}/credentials/{credential_id}/mcp_oauth_validate
```

Replace `{vault_id}` with the ID of the vault that holds the credential, and replace `{credential_id}` with the ID of the MCP OAuth credential you want validated. Take care with the suffix, which is written in lowercase with underscores, and note that the method is `POST` and not the `GET` used to retrieve a credential.